The **Linked customers** section, on the **Overview** tab of an OAuth app in the Claude Console, lists the app's active connections of every type. Reaching it takes the Admin role: open the app from the OAuth apps page. A sign-in connection from the Sign in with Claude beta, which links the app to one user's Claude account, appears there with the type `individual`, and its row doesn't name the user.